**The commerce-agents backend interface across business shapes**

The backend interface in Anthropic's commerce-agents repository covers more than a single-seller store. On a marketplace, seller becomes a search dimension, and the merchant agent acts for the operator that the session names. Under account or contract pricing, the quoted price is the one belonging to the session's account. A business with no checkout of its own can turn the cart off or hand it to a quote, a purchase order or a hosted checkout URL.